**I deployed the `cloudflare-containers/` example from the Managed Agents self-hosted sandboxes quickstart and it turns down every single job. What's blocking it?**

Check whether `ALLOW_ENVIRONMENT_KEY_IN_SANDBOX` is set. The `cloudflare-containers/` example in the anthropics/claude-quickstarts self-hosted sandboxes for Claude Managed Agents refuses all work until you set it.

The example behaves this way because it still has to pass the environment key, which you mint in the Console, into the container. That differs from the Daytona, Modal and Vercel examples, where the sandbox no longer holds the key and receives a per-session secret instead. Setting `ALLOW_ENVIRONMENT_KEY_IN_SANDBOX` means accepting that the key is inside the container, and the README in `cloudflare-containers/` says when that trade is acceptable, so read it before setting the flag.